With the `ant` CLI, a Linked billing customer's OAuth access token (Claude Platform OAuth, beta) is supplied by setting `ANTHROPIC_AUTH_TOKEN` for the command. The token is not used if `ANTHROPIC_API_KEY` is also present: `ant` sends the key in place of the token. The Claude API then authenticates the command's request with the key, and the request isn't confined to that customer. Unset `ANTHROPIC_API_KEY` in any shell where `ant` runs on a customer's behalf.